**Avoiding a dangling call in saved history**

A tutoring app saves conversations so that students can resume them. Its loop appends Claude's response as soon as it arrives, then pauses for a slow grading job. An error during one pause leaves a saved history ending in a tool call with no answer.

For async tools on the Claude Messages API, on models that support them, the fix is ordering. Store a response only once each of its calls has a result. The risky stretch is the hold, when a `wait` call is left unanswered until a running call finishes or time runs out. Finish the hold, build all results in a list, and only then store, as in this simplified Python:

```python
# Hold finished; results has a tool_result for each call
messages.append({"role": "assistant", "content": response.content})
messages.append({"role": "user", "content": results})
```

An error during the hold then can't leave a call unanswered in `messages`.